**Session tool overrides and approval on Amazon Bedrock**

A session's override of the agent's tools replaces those tools for that session. This holds in Claude Managed Agents on Amazon Bedrock, which is in beta. An approval requirement configured on the agent's toolset is therefore not enough for a session that overrides the tools. The override needs the `always_ask` permission policy too, which makes each call wait for approval:

```json
{"type": "always_ask"}
```

Within the override, set it on the toolset's `default_config.permission_policy` and on each per-tool `configs` entry that names another policy.